Pairing, the step that connects a Slack workspace to a Claude organization for Claude Tag (Claude working in the team's Slack channels), is Owner-only. The person doing it must be an Owner or Primary Owner of the Claude organization that will hold the pairing. Being an Owner in some other Claude organization does not count for this step.